Kenji has inherited a Go project from a colleague who tracked everything the team had deployed in a spreadsheet. He doubts that the spreadsheet is current and wants an inventory that comes from the API itself.

With the Anthropic Go SDK, the beta method `client.Beta.Deployments.List` provides that inventory. It needs no ID, only a context and an `anthropic.BetaDeploymentListParams` value:

```go
var params anthropic.BetaDeploymentListParams
page, err := client.Beta.Deployments.List(ctx, params)
```

The method calls GET /v1/deployments. What comes back is not a plain slice but a paginated value, `*pagination.PageCursor[anthropic.BetaManagedAgentsDeployment]`. Its element type is the same deployment type that `client.Beta.Deployments.Get` returns for a single deployment ID, so Kenji can describe listed and fetched deployments with shared code.